# Upgrade checklist: what to search for before adopting API version `2026-10-21`

Newer Claude SDK and `ant` CLI releases send `2026-10-21` by default. On that version some Admin API and Claude Enterprise responses stop including old fields, silently. A text search of the codebase finds the risk before production does. Work through each term and decide whether the match reads a response or builds a request.

**Search `group_type`.**
- Read from an organization or workspace rate limit response (listing, or setting a workspace's limits): change to `group.type`.
- Sent as a query parameter: leave it.

**Search `workspace_id` near API key code.**
- Read from a list, retrieve or update response: change to `scope` and revisit the logic. `scope.workspace_id` is always a real workspace ID, including for the Default Workspace. A key valid for all workspaces has `scope: {"type": "organization"}` and no ID.
- Used as the filter on the key list: leave it.

**Search `roles`, `group_id` and `name` in RBAC (role-based access control) code.**
- `roles` on a group, from create, list, retrieve or update, is now `role_ids`.
- `group_id` on a group member, from list, add or remove, is now `rbac_group_id`.
- `name` on a role, from list or retrieve, is now `display_name`.

**Search `email` and `summaries` in Claude Enterprise Analytics code.**
- `actor.email` in per-user usage and cost reports is now `actor.email_address`.
- `summaries` in activity summaries is now `data`.

**Confirm with real output.** A successful status code proves nothing here, because the request succeeds whether or not the code finds its field. Run each affected call once on the new release and assert that the new field is present in the result.